**Why cached Claude input costs more to write and less to read**

Putting tokens into Claude's cache carries a premium over the base input rate: 25 percent extra when the entry has a 5-minute lifetime, and double the base rate when it has a 1-hour lifetime. Retrieving those tokens later is billed below the base rate, at a fraction that differs from one model to another. A cost estimate therefore needs the read multiplier of the specific model in use. These write and read rates make up the pricing of prompt caching on the Claude API.